**Making and drilling law school flashcards**

For memorization work, Anthropic's claude-for-legal Law Student Plugin offers both card creation and card drilling through a single skill. Its cards are kept in markdown on a per-subject basis and grouped into Leitner-style buckets, meaning groups based on how well each card is remembered. A session mode is available through the option `--session <n>`. The skill that does this is invoked with a subject, as `/law-student:flashcards [subject]`.